**Q: Why do `claude update` and `claude doctor` touch my shell startup files? Which ones do they read?**

Both Claude Code commands scan your shell configuration to find an outdated `claude` alias. The files they check are:

- `~/.zshrc`, or `$ZDOTDIR/.zshrc` when you have set the `ZDOTDIR` variable
- `~/.bashrc`
- `~/.config/fish/config.fish`
- On macOS only, whichever of `~/.bash_profile`, `~/.bash_login`, and `~/.profile` exists first, checked in that order

The macOS item means a single file, not all three. If `~/.bash_profile` exists, that is the one scanned, and `~/.bash_login` or `~/.profile` is used only when the names ahead of it are missing.